**Which Claude Tag surface uses your connectors and your seat**

When Claude in Slack works through your personal claude.ai connectors, charges the usage to your seat and credits you with the work, you are in a one-to-one DM with Claude Tag. Pull requests are the exception to that attribution, since the Claude GitHub App appears as their author instead of you. A DM also leaves channel and workspace memory untouched, so what Claude does in that conversation isn't part of what channel threads later build on.